The LawY MCP server, which lets users work with their LawY legal matters from Claude, includes five tools for adding, changing and organizing documents. They are `add_document`, `request_document_upload`, `update_existing_document`, `move_document` and `create_folder`. These five sit among the 11 tools named in the LawY listing in the Claude marketplace.